**Our allowlist doesn't include `~/Claude/Projects`. Where do files end up when someone adds them to a project in Claude Desktop on 3P?**

In Claude Desktop 20.24353.0 or later on third-party (3P), when `allowedWorkspaceFolders` leaves out `~/Claude/Projects`, the app keeps the files that users add to a project in `Claude/Projects` inside a listed folder that is in the user's home folder. Listing either `~/Documents` or `~/Documents/Claude`, for example, puts them in `~/Documents/Claude/Projects`. Sharing matters here: if a user shares that listed folder with other people, those people can read the project's files. The app skips some folders, such as code repositories and Dropbox folders, and users can't add files if no listed folder is usable.